**Q: Quick check: with the Claude API's beta computer toolset, a double-click that gives no position happens wherever the cursor already is?**

Yes. The `double_click` action double-clicks the left mouse button at the specified (x, y) pixel coordinate, and when `coordinate` is omitted it acts at the current cursor position instead. In the Claude API beta Messages reference, the call is a `BetaComputerDoubleClickToolUseBlock`, a tool use block with `name: "double_click"` and `toolset_name: "computer"`, and its `input` has the type `BetaComputerDoubleClickInput`. A `double_click` call with no `coordinate` is therefore valid, and its target is the cursor's present location.